A special education teacher chooses to preview tiered materials before they are built and wonders whether a preview is just a rough guess. In the k12-lesson-differentiation skill, part of Anthropic's anthropics/k12-teacher-skills repository, the quick draft is built on Steps 2–3, never instead of them.

Claude is told to run Step 2, grounding in standards, in full, with every Learning Commons Knowledge Graph call exactly as written. It also applies Step 3, the eight differentiation rules, before sketching anything. The skill treats a draft sketched without the Step 2 grounding as a critical failure.

What makes it a draft is the format. It is chat text only. The teacher plan and three tier documents are made at Step 5, which runs in the turn the teacher gives the go-ahead.